**Comparing the Five AI Capabilities of monday**

monday, an AI workspace offered through the Claude Marketplace, lists five capabilities. They differ in what they start from and what they produce. All descriptions below are claims from monday's Marketplace listing.

| Capability | What it is or starts from | What the listing says it does |
|---|---|---|
| Agents | Ready-made or custom agents | They join the team and start working right away. |
| Sidekick | A personal assistant | It knows what the user is working on and helps get it done. |
| monday vibe | The user's ideas | It turns them into live, working apps on the customer's data. |
| AI Notetaker | Meetings | It produces notes and action items. |
| AI workflows | A simple description | They automate a process end to end. |

Agents and Sidekick are the easiest pair to confuse. Agents are presented as members of a team, assigned and reviewed "like any teammate", and the listing's headline for them is "Run an unlimited workforce for any job." Sidekick is presented as help for an individual, under the headline "Get a personal assistant for every task."

monday vibe and AI workflows both build something, but the results differ. The first yields an app, and the listing claims that any business app can be built in minutes. The second yields an automated process in which the user decides where people step in, which the listing frames as scaling with full control.

AI Notetaker is the capability tied to meetings, and its action items are meant for both the team and agents to act on.